# Code review: a bulk edit to a federation issuer

A teammate proposed this request body for the Claude API's beta Update Federation Issuer endpoint (`POST /v1/organizations/federation_issuers/{federation_issuer_id}`). The target is a federation issuer, a trusted external OIDC identity provider, whose current JWKS (signing key) configuration includes a `discovery_base`.

```json
{
  "name": "GitHub_Actions",
  "jwks": {"type": "discovery", "ca_cert_pem": "..."},
  "jwks_polling_disabled": true,
  "max_jwt_lifetime_seconds": 259200
}
```

**`name`:** This value is not a valid slug. Only lowercase letters, digits and hyphens are allowed, with a length of 1 to 255 characters. Use `github-actions`, and first confirm that no other issuer in the organization has it, because a duplicate returns 409.

**`jwks`:** The author meant to change only the certificate. The endpoint is a partial update overall, but `jwks` is swapped as one unit: the object you send becomes the whole configuration. This one omits `discovery_base`, so include it if it should stay. The value must be a `BetaJWKSDiscovery`, a `BetaJWKSExplicitURL` or a `BetaJWKSInline`.

**`jwks_polling_disabled`:** Remove this line. Polling is paused automatically by the system, and `true` is rejected. The field exists so that `false` can re-enable polling after such a pause.

**`max_jwt_lifetime_seconds`:** 259200 seconds is 72 hours, above the maximum of 176400 (49 hours); the minimum is 1. The number caps the spread from `iat` to `exp` in an assertion. Assertions need both claims, and one without `iat` is rejected whatever the cap.

Revised body:

```json
{
  "name": "github-actions",
  "jwks": {"type": "discovery", "ca_cert_pem": "...", "discovery_base": "..."},
  "max_jwt_lifetime_seconds": 176400
}
```